Two scripts at a game studio start Managed Agents sessions. In the trace viewer, the session creation from Tomás's script has the agent's first round of work nested under it, and the one from his teammate's script doesn't. He wonders whether the second script loses data.

The difference comes from the create request. The Claude API's `anthropic.sessions.create` OpenTelemetry span has an `anthropic.session.turn` child only when the request has non-empty `initial_events`. A turn is the agent's work on a session thread for one trigger, such as a message. With initial events, the span for the first turn, and for any retry of it, sits under the API's create span. Its other children are MCP client spans.

The teammate's script sends no initial events, so no turn appears there. In both cases, the Anthropic SDK's `anthropic.sessions.create` span has the API span for that request as its child.